An administrator who wants every request in a Claude Platform workspace limited to certain inference geographies can enforce the limit at the workspace level. Any request whose `inference_geo` parameter names a geography outside the permitted set then fails with a 400 error. The workspace setting that holds this set is `allowed_inference_geos`. It cannot be changed on Claude Models on Google Cloud (Anthropic managed), where all geos are allowed.